**Q: New to the Claude apps gateway. What does someone in both `no-web` and `opus-users` actually get from this config, and what changes if I drop the `policy_mode` line?**

```yaml
managed:
  policy_mode: layered
  policies:
    - match: { groups: [no-web] }
      cli:
        permissions: { deny: ["WebFetch"] }
    - match: { groups: [opus-users] }
      cli:
        availableModels: [opus, sonnet]
    - match: {}
      cli:
        availableModels: [sonnet]
        enforceAvailableModels: true
```

As written, in `layered` mode (Claude Code v2.1.316 or later on every gateway replica), all three policies apply, and the user's `availableModels` is `opus` and `sonnet`. Without that line, the gateway uses the default, `first_match`: only the `no-web` policy is merged onto the `match: {}` catch-all, so the user gets `sonnet` alone. The other two settings come out the same either way: `permissions.deny` contains `WebFetch`, and `enforceAvailableModels` is `true`.